Target customer, category claim, key differentiator and value proposition are the four elements Claude analyzes to show how a rival positions itself. Separately, it records the rival's founding, size, target market, and funding or revenue if public, together with its product positioning and its recent launches, funding, partnerships and customer wins. The four elements form the Positioning Analysis, and the company profile forms the Competitor Overview, in briefs made by the competitive-brief skill of the product-management plugin in anthropics/knowledge-work-plugins.